**Pull request review: a README paragraph about data retention**

The organization that owns this repository has legacy zero data retention (Legacy ZDR) enabled on the Claude API. Under it, Anthropic keeps no prompts or responses at rest once the response is returned, apart from what is needed to comply with law or combat misuse. The pull request adds this text:

```text
All of our Claude traffic is ZDR:
1. The service only calls /v1/messages, including for code execution.
2. Prompts are drafted in the Claude Console playground.
3. Results are forwarded to a third-party ticketing tool.
4. Analysts review exports with Claude for Excel.
```

**Line 1.** The path is not the test. Legacy ZDR reaches the Claude Messages and Token Counting APIs only for features shown as eligible in Anthropic's feature eligibility table. Code execution is marked "No" there, so those calls are not covered. Please separate them from the eligible ones.

**Line 2.** Anything done in the Claude Console is outside Legacy ZDR, and playground is part of that exclusion.

**Line 3.** Whatever the ticketing tool processes is beyond the arrangement, as is data handled by any third-party website, tool, or integration. Some vendors may have a similar offering. Read this vendor's data handling practices and describe them on their own line.

**Line 4.** Claude for Excel is not currently ZDR-eligible.

**Heading.** With these four corrections, "All of our Claude traffic is ZDR" is untrue and should be removed. Before merging, confirm the rewritten list against our contract terms or with our Anthropic account representative, since those give the most up-to-date information on which products and features are ZDR-eligible.